**Q: The module path for Claude's Go library ends in `/v2`. So do I write `v2.NewClient()` in my code, or do I need an alias?**

Neither is needed. Although the path of the Anthropic Go SDK ends in `/v2`, the package is imported as `anthropic`, so your code writes `anthropic.NewClient()`, `anthropic.MessageNewParams` and so on.

Add the module to your project first:

```bash
go get github.com/anthropics/anthropic-sdk-go/v2
```

Then import that same path:

```go
import (
	"github.com/anthropics/anthropic-sdk-go/v2" // imported as anthropic
)
```

The `/v2` suffix belongs in both places, the `go get` command and the import line. The library requires Go 1.25+.